A developer who adds a deadline with `context.WithTimeout` and still sees `streaming is required for operations that may take longer than 10 minutes` has set the wrong kind of timeout: in the Anthropic Go SDK, a context timeout has no effect on this error. A non-zero `option.WithRequestTimeout()` on the client or on the request does remove it, though the value should leave enough time for Claude's response and the network may still drop an idle connection. The recommended fix is to stream the response by calling `client.Messages.NewStreaming()`.